**Is there a `url` argument for web fetch in the Python SDK?**

*Can't find where to pass the address I want Claude to read. Does it belong on the tool object?*

The address goes in the text of the user message. The tool entry declares web fetch and its options:

```python
import anthropic

client = anthropic.Anthropic()

response = client.messages.create(
    model="claude-opus-5-6",
    max_tokens=4096,
    messages=[
        {
            "role": "user",
            "content": "Please analyze the content at https://example.com/article",
        }
    ],
    tools=[{"type": "web_fetch_20250910", "name": "web_fetch", "max_uses": 5}],
)
print(response)
```

In this Messages API call, `web_fetch_20250910` is the basic version of the tool, and `"max_uses": 5` allows up to five fetches in the turn. Web fetch is a server tool, which means the API retrieves the page during the request and your Python code downloads nothing.